A team that reviews infrastructure changes, previews them with a plan, and then applies them can handle Claude Platform resources the same way. Agents and environments for Claude Managed Agents, for example, can be written as code and changed through that familiar review, plan, and apply cycle. The tool that makes this possible is the Anthropic Terraform provider, which is in beta.